`verifier` is a sub-agent (a helper agent the main agent can delegate to) that the Chief of Staff breakout of Anthropic's agent-sdk-workshop leaves out of its starting config, where the enabled sub-agents are `summarizer` and `writer`. The workshop proposes adding `verifier` in `config.py` as an experiment. The question to test is whether the agent then catches itself when it is about to put something in a briefing that contradicts the documents.